**Coding agent on the Claude API, each turn finishes in about 40 seconds, back to back. Longer cache expiry means more hits, surely?**

Not with that traffic. Every turn reads the prompt cache entry, and every read refreshes its timer, so a 5-minute entry never gets near expiry when turns generate in well under 5 minutes and follow one another directly. Continuous traffic on a shared prefix behaves the same way. Switching to the 1-hour TTL would add no hits; it would only bring the doubled write price (2x base input, against 1.25x for the 5-minute TTL). The default is strictly cheaper here:

```json
"cache_control": {"type": "ephemeral"}
```